A developer adapting a research workflow notices eleven nearly identical shell commands just before the report is written and is tempted to merge them into one line. The earnings-preview-single skill in the S&P Global plugin, in Anthropic's financial-services repository, forbids that. At the start of Phase 7, which generates the HTML report, Claude must read all 11 intermediate files before writing any HTML: the ten data files plus `calculations.csv`, which holds the derived values. The skill calls this a blocking prerequisite. Each `cat` command has to be its own separate bash tool call, with none combined and no file skipped, so that each file's contents are individually loaded and visible in the conversation. The first and last calls are:

```bash
cat /tmp/earnings-preview/company-info.txt
```

```bash
cat /tmp/earnings-preview/calculations.csv
```